Claude for Outlook, the add-in that brings Claude into the Outlook inbox and calendar, requires Exchange Online through Microsoft 365. Mailboxes hosted on Exchange on-premises are not supported. Several Outlook clients are unsupported too: the perpetual or volume-licensed editions of Outlook 2016 and Outlook 2019, Outlook on iOS, and Outlook on Android.